Making reports follow a company template, running an analytical procedure that is particular to one firm, and giving documents the house branding are organizational needs. Keeping a personal document template, a specialized data pipeline, or your own conventions for generating and deploying code are individual ones. One Claude API feature fits both groups: Agent Skills, folders of instructions, scripts and resources that a Messages API request specifies in `container` and runs through the code execution tool.